`deleted_at` marks a chat that a user deleted in claude.ai but that the Claude Compliance API can still read. Requesting such a chat does not produce a 404. The chat comes back with this field populated and with its message content missing. A `Chat conversation not found` 404 points to other causes: a hard delete through the API, removal by retention policy, or an organization that the key cannot read.